Farm advisers using a soil-report app see "Something went wrong" for every failed batch. The developer wants wording that reflects the cause.

Her batches are workflow runs, the many-piece jobs an agent starts with dynamic workflows in Claude Managed Agents (beta, `managed-agents-2026-04-01`). When `workflow_run.status_ended` has `result.type: "error"`, the cause is in `result.error.type`. A Python lookup on the `result` dict covers it:

```python
TEXT = {
    "timeout_error": "The run's lifetime passed",
    "thread_limit_error": "The run went over its thread limit",
    "program_error": "The workflow failed",
    "unknown_error": "The run could not be continued",
}
text = TEXT.get(result["error"]["type"], "The run failed")
```

`unknown_error` has three possible causes: the server couldn't continue the run, the run exceeded one of the server's further limits on a workflow, or the session terminated on an unrecoverable error. The fallback text matters because new values can appear. An unrecognized one is a generic failure, and `result.type` still reads `"error"`.